**I figured Claude Platform on AWS would take a bearer token like our Bedrock upstream does. What auth does the Claude apps gateway actually use for it, and what wins if I set more than one?**

An `anthropicAws` upstream has two auth modes, and a bearer token isn't one of them. The first is an API key in `auth.api_key`, which the gateway sends as the `x-api-key` header. The second is SigV4, AWS request signing. When an API key and SigV4 credentials are both set, the API key takes precedence.

For SigV4 without writing credentials into the config, use an empty `auth: {}`. That selects the AWS SDK's default credential chain, the same one an Amazon Bedrock upstream uses. The provider requires Claude Code v2.1.198 or later.